Mei teaches a group of junior engineers who use Claude Code on a shared repository. One of them asks her what would happen if Claude overlooked the written warning about the main branch and tried to push anyway. With only a written warning, she admits, nothing would stand in the way.

What she needs is a pre-tool-use hook. In Claude Code, this is code that runs before Claude takes an action, and it can block that action outright. If Claude attempts the push to main, the hook runs first and stops it.

A rule in CLAUDE.md, the guidance file Claude loads at launch, works differently: it is a polite request that depends on Claude reading and respecting it. The hook provides real enforcement, so Mei moves the push rule out of CLAUDE.md and into a hook.